**I inherited our proxy setup and need to allowlist our Claude for Government tenant, but nobody left me the ID. How do I get it?**

Anthropic supplies the tenant ID during onboarding, so your agency's onboarding records are the first place to check. If you can't find it, contact Anthropic support and request the tenant ID for your deployment. It has the form `umb_` followed by a lowercase UUID with dashes. That value goes into the `Anthropic-Allowed-Tenant-Ids` header that your proxy injects for tenant restrictions, the feature that limits which Claude for Government tenants can be reached from your network.